**Q: Claude Tag won't answer in a channel we share with a vendor. Why, and who can change that?**

A channel your workspace shares with another company is a Slack Connect channel, and Claude Tag replies there only under certain values of `How should Claude work in channels with guests`. The value, set on the channel or inherited, must be one of these:

- `Channel only`, which an Owner or a Claude Tag admin (an Enterprise role with the `Claude Tag Admin` permission) of your Claude organization can choose.
- `Full access`, which only an Owner can choose.

Even then, Claude Tag works in that channel with limited access. It is also off by default wherever a Slack guest is present.